# Decision guide: which payment method to use for Claude

The payment methods that Anthropic accepts depend partly on the kind of account. An unsupported method is one of the common factors behind a declined transaction, so it is worth settling this choice before paying.

| Payment method | Accepted by Anthropic? | Condition |
|---|---|---|
| Credit card | Yes | All purchases |
| Debit card | Yes | All purchases |
| ACH bank transfer | Yes, for some accounts | API accounts on monthly invoicing |
| PayPal, Venmo or another third-party payment processor | No | The transaction will likely be declined |

**For any Claude purchase,** a credit card or a debit card is an accepted method.

**For an API account on monthly invoicing,** there is one more option. Anthropic also accepts ACH bank transfers from these accounts, alongside cards. Both parts of the condition apply: the account is an API account, and it is on monthly invoicing.

**For someone who usually pays online with PayPal or Venmo,** the answer is to switch to a credit or debit card, because Anthropic does not accept third-party payment processors.

**Choosing among several cards.** An accepted type of card can still be declined because of its location. Anthropic publishes a list of supported billing locations, and both the billing address and the origin country of the payment method need to be eligible under that list. The two also need to agree with each other: the billing address should match the payment method's origin country. A card that meets both location conditions is the better pick over one that does not.